A Skill reference is an entry in `container.skills` of a Claude API Messages request, with a `type`, a `skill_id`, and an optional `version`. Its `version` can be a version ID or `latest`. For Anthropic Skills, the pre-built ones with `type` set to `anthropic`, the catalog version is accepted too. This Python `container` value uses a version ID for a custom Skill:

```python
container = {
    "skills": [
        {
            "type": "custom",
            "skill_id": "skill_01AbCdEfGhIjKlMnOpQrStUv",
            "version": "skver_01AbCdEfGhIjKlMnOpQrStUv",
        }
    ]
}
```